Both tool search and prompt caching deal with tool definitions on Claude Platform, in different ways. Tool search keeps definitions out of the context window until Claude asks for them, which lowers how much context they use. Prompt caching leaves the token count as it is and reduces what repeated definitions cost on subsequent requests. The two can be used together: tool search loads fewer definitions, and prompt caching amortizes the cost of the definitions that remain.